A team that onboards in the browser, or that wants Auto-fix on its pull requests, has a preferred way to give Claude Code cloud sessions GitHub access: authorize the Claude GitHub App as part of web onboarding. Repository reach under this method depends on visibility. Public repositories are all reachable, while a private one is reachable only when the Claude GitHub App has been installed on it.